Owen administers Claude API workspaces for a game studio. A producer hands him two memory store IDs to be cleaned up using old sessions: one belongs to the staging workspace, and the other was archived when a project ended. Owen's tooling runs in the production workspace.

The cleanup would be a dream, the asynchronous job started by `POST /v1/dreams` that reads a memory store and past sessions and produces a reorganized version. The store to read is given in the `memory_store` entry of `inputs`:

```json
{"type": "memory_store", "memory_store_id": "memstore_..."}
```

That store must be in the same workspace as the dream, and it must not be archived. The staging store needs a dream in the staging workspace, and the archived store doesn't qualify as input. Create a Dream is a beta endpoint (`anthropic-beta: dreaming-2026-04-21`) in the research-preview Dreams API.